Policy drift is the state in which a written AI governance policy has stopped matching practice. Finding it involves looking across a team's saved AI impact assessments, use case triage results and vendor reviews. The ai-governance-legal plugin from anthropics/claude-for-legal has an agent that watches for this drift and proposes updates, named `policy-monitor`, and the sweep is invoked as:

```
/ai-governance-legal:policy-monitor
```